Thinking type `adaptive` is the one to send with `block_binding` when a Claude model runs the preserved-thinking check, which matches replayed `thinking` blocks against the conversation that produced them. `block_binding` itself needs the Claude Messages API beta header `thinking-binding-controls-2026-08-01`. Claude Fable 5.2 shows why the type matters: `enabled` is a 400 on that model. Adaptive is also what Claude Fable 5.2 runs with when the request contains no `thinking` key.